Whether a team reaches Claude through Microsoft Foundry (hosted on Azure or hosted on Anthropic), Claude Models on Google Cloud (Google managed or Anthropic managed), Claude Platform on AWS or the Claude API, it can give the model an advisory token allowance to pace an agentic loop. All of these platforms carry the feature, task budgets, as a Messages API beta. Platform support alone does not settle the question, since each platform has a list of supported models and those lists are not all the same.